**Q: My npm install of Claude Code dies with EACCES, permission denied. I always fix those by putting sudo in front. Same here, right?**

Do not use sudo for this. Running the install with sudo is one of the two usual causes of the EACCES error; the other is a global npm directory owned by root. There are two better fixes for Claude Code.

The first is to skip npm and use the native installer:

```bash
curl -fsSL https://claude.ai/install.sh | bash
```

The second is to fix npm's prefix:

```bash
npm config set prefix ~/.npm-global
```

If you take the second route, also add the `bin` directory under `~/.npm-global` to your PATH.